Rafael leads a team whose accounting tools already return JSON. Partner developers keep emailing to ask what fields to expect and what type each one is, and he wonders whether formally describing the output is worth the effort.

In the Model Context Protocol (MCP) specification 2026-07-28, a tool definition can include an optional `outputSchema`, a JSON Schema for the tool's structured results. Providing one helps both clients and LLMs handle those results in four ways. It enables strict schema validation of responses. It supplies type information for better integration with programming languages. It guides clients and LLMs to parse and use the returned data properly. It also supports better documentation and developer experience, which speaks to Rafael's inbox problem. Once his team publishes an `outputSchema` for a tool, their server MUST return structured results that conform to it.